Bioinformatician Marcelo notices that Claude speeds up his analysis only while he sits at the keyboard feeding it one instruction after another. The Claude Academy course AI Fluency for Scientists (beta) describes this limit: in a chat you direct every step, so the AI saves you time only while you are there. The part of the course titled "Learn to work agentically" teaches the alternative, which is handing over a whole workflow, and it also teaches how to know whether the result can be trusted. Marcelo would finish that part with two things. One is a tested skill that does part of his work the way he would do it. The other is an agent that reports on his field every week.